Seeing two `thinking` blocks in a row, the developer of an IT help desk agent on `claude-mythos-5-1` wonders which one captions the tool call that follows.

The one with text is a progress update (beta), a short note Claude writes between tool calls. It is a separate `thinking` block with its own signature. It sits after any reasoning block and directly before the `tool_use` or `server_tool_use` block it introduces. With `display: "updates"` and the `thinking-display-updates-2026-08-18` beta on the Claude API, `content` can look like this:

```json
[
  {"type": "thinking", "thinking": "", "signature": "EqMBCkYICxIM..."},
  {"type": "thinking", "thinking": "The VPN log shows timeouts. Checking the proxy settings.", "signature": "Es8CCkYICxIM..."},
  {"type": "tool_use", "id": "toolu_01A09q90qw90lq917835lq9", "name": "read_file", "input": {"path": "proxy.conf"}}
]
```

The first block is empty reasoning, and the second is the caption for `read_file`.